**Two responses, one turn: which blocks do I save to history?**

*Using Resumable Messages. Response 1 had a finished thinking block and hit `max_tokens` during the text. Response 2 ended normally. What's the final assistant turn?*

It's the thinking block from response 1 plus the text block from response 2. With Resumable Messages (beta on the Claude API), the text block in the second response arrives whole: it holds the output written before the pause and the new output after it. The partial text from response 1, which appeared as an `incomplete_text` item in `incomplete_content`, isn't part of what you keep, because response 2 already includes it. Those two blocks form one assistant turn produced by two requests.